Enterprises, public sector organizations and service providers buy AI and data, cloud, cybersecurity, networking, data center and automation solutions from a privately held provider that has more than 35 years of experience and works globally. That provider is World Wide Technology, abbreviated WWT. Anthropic profiled it as a large North American company in a customer case study whose listed product is Claude Code.